**`system` and `tools` across compaction**

The `system` and `tools` parameters must stay constant for kept thinking, meaning thinking blocks in turns after the compaction block, to remain valid in the Claude API compaction beta (`compact-2026-09-04`). On models with preserved thinking, such as claude-sonnet-5-5, they have to be the same on the requests that produced the thinking, on the compaction request, and on the requests that follow. There is one exception: a tool marked `defer_loading: true` that nothing has referenced.